An admin on Claude Enterprise may turn Claude Cowork off and find that Claude continues to run code and work with files in chats. This happens when "Chat", "Cloud code execution and file creation" and "Chat and Cowork unified" are all on. The last of these controls the unified Claude experience, which combines Chat and Cowork and is not switched off along with Cowork. Organizations using customer-managed encryption keys, zero data retention or the HIPAA-ready configuration cannot yet get the unified experience.